How fast a Claude-based classifier responds and how much each of its decisions costs can both be measured when evaluating it. Speed is captured as 95th percentile response time, and expense is captured as cost per classification. These were the two key metrics in a reference answer from the evaluation recorded in the Claude Cookbook guide "Retrieval augmented generation", dated July 2, 2024.